**Good enough to steer by, not to announce**

A gain that keeps showing up over repeated runs of each prompt is genuine evidence that a change to a Claude app helped, even on an eval where no cases were held out. It can guide the next round of edits. It should not be published as the result, because without a held-out set the headline is only something to iterate on. A hill-climbing report signals this status by labelling each round's score from an unsplit eval as directional.